On her first day with Claude Code, a data analyst opens the help menu to see what is available. She then presses `q` to leave, a habit from years of terminal pagers, and wonders which key actually closes the menu.

Escape closes it. Claude Code maps Escape to the `help:dismiss` action in the `Help` keybinding context, which applies while the help menu is visible.

Since her fingers reach for `q`, she can assign that letter to the same action. Running `/keybindings` creates or opens `~/.claude/keybindings.json`, where she adds this block:

```json
{
  "bindings": [
    {
      "context": "Help",
      "bindings": {
        "q": "help:dismiss"
      }
    }
  ]
}
```

Claude Code detects changes to the file and applies them without a restart.